**kubectl command for loading a private CA into self-hosted Claude Managed Agents? It's for an MCP host.**

First check your server values file for `server.trustedCA.configMapName`, since the answer depends on it.

If it isn't set, set it to `cma-trusted-ca`, save your certificate authority's certificate as `ca.pem`, and create the ConfigMap:

```bash
kubectl -n cma-server create configmap cma-trusted-ca --from-file=ca.pem
```

If the value is already set, skip that command. Add your authority's certificate to the `ca.pem` in the ConfigMap that the value names.

This applies to Kubernetes installs where your own authority signed the Model Context Protocol (MCP) host's certificate. Do it before you allow the host in `mcp.allowed_hostnames` and apply that change.